The team behind a warehouse inventory assistant is drawing up a table: which failures from the Claude API does their Java backend have to repeat by hand, and which are repeated for them? The Anthropic Java SDK answers half of the table, because it automatically retries these error types:

* Connection errors and timeouts
* 408 Request Timeout
* 409 Conflict
* 429 Too Many Requests
* 5xx server errors

By default each such failure gets up to two retries. A scanner upload that triggers a 429, or a momentary 5xx from the server, is therefore attempted again without extra code. The status list is not the final word in every case: when a response carries an `x-should-retry` header set to `true` or `false`, the SDK obeys that header instead of the status.